When several ERP invoices or bills could correspond to one blockchain transaction and no backend ranking is available, the closest amount counts most. Date is weighed next, favoring the latest document before the transaction, and name hits from the `freeText` search are weighed last. This ordering (amount, then date, then name) is applied client-side to the fallback results in Branch A, the transaction-hash path, of the `tres-invoice-bill-matching` skill in the TRES Finance plugin for Claude Code.